An enterprise account lawyer manages multi-year master services agreements that require 12 months' notice to end. He worries that an automated alert would reach him after the notice window had already closed.

The concern fits the defaults in Renewal Watcher, the managed-agent template in anthropics/claude-for-legal. Its `deadline-calculator` worker sorts contracts into lookahead tiers of overdue / 30 / 60 / 90 / 180 days, and the longest of those is shorter than his notice period. The README says teams with longer cycles, such as multi-year enterprise MSAs with 12-month notice windows, should adjust the tier thresholds. The same advice covers shorter cycles, such as SaaS order forms under one year. The change goes in two places: the thresholds in the deadline-calculator prompt, and the corresponding sections in `alert-writer.yaml`, which configures the worker that writes the report.